**Decision guide: which Amazon Bedrock code must change for `anthropic` Python SDK 1.x?**

Two areas of Bedrock code are affected by the move from 0.x: client construction and stream handling.

**Does the client have a region?**

`AnthropicBedrock` and `AsyncAnthropicBedrock` try `aws_region=` first. Next come the environment variables `AWS_REGION` / `AWS_DEFAULT_REGION`, and last the region set for the boto3 session or `aws_profile`. For each construction, pick the matching case:

- *It passes `aws_region=`.* The region is settled at the first step.
- *It passes `aws_profile`, and that profile has a region.* Leave it. Version 1.x consults the profile when looking up the region.
- *A Dockerfile, env file, deployment manifest or AWS profile config clearly provides a region.* No edit is needed.
- *Nothing provides one.* Add `aws_region=` or set `AWS_REGION`.
- *It is unclear.* List the call site for its owner and do not make up a region. Hardcode `"us-east-1"` only after confirmation that the 0.x implicit default was what the service really used.

**Does the code touch invocation metrics in streams?**

Bedrock streams on 1.x no longer yield event types unknown to the SDK. They are skipped, and `amazon-bedrock-invocationMetrics` is the one known frame this affects.

- *The code filtered that frame out.* Remove the filter, since the frame no longer arrives.
- *The code used the metrics.* They are lost on 1.x. Raise this as a decision for the project owner and open an issue with the SDK, which it asks affected users to do.